A research manager at a commodities trading desk is asked to approve connecting Claude to the team's Rystad Energy account. His main question is whether an AI assistant running queries could accidentally alter something in that account.

For Rystad Energy - Ask Data, the Claude marketplace plugin that links Claude to Rystad's data cubes (proprietary datasets such as UCube and PowerCube), the listing answers this directly: "The connector is read-only." It runs queries against the data the user subscribes to, and it never changes anything in the user's Rystad account. What the connector does is find cubes in the subscription that can answer a question and return figures from them. The manager's analysts can ask questions of their subscribed data through Claude while the Rystad account itself stays as it was.